**Can I see when a Managed Agents session summarizes its context, or when it calls the model?**

Both are visible on the beta Claude Managed Agents event stream, `GET /v1/sessions/{session_id}/events/stream`.

The `agent.thread_context_compacted` event indicates that context compaction, meaning summarization, occurred during the session. It has the fields `type`, `id` and `processed_at`, and the timestamp records when the compaction was processed.

Model calls are marked by two span events. `span.model_request_start` is emitted when the agent initiates a model request, with `processed_at` giving the time the request started. `span.model_request_end` is emitted when a model request completes.